**Searching for flights inside Claude**

A person who wants to look up flights from within Claude or Claude Desktop can find a connector for that purpose in the Claude marketplace. It puts flight search directly into Claude, and its listing names both Claude and Claude Desktop as places where it works. That connector is Kiwi.com, which its own description also calls the Kiwi connector.